Log entries at a wedding-planning startup show role assumptions coming from an outside AWS account, and the developer of its Claude vendor-matching bot wants a checklist for recognizing the legitimate ones. The roles belong to customer-owned storage on Amazon S3, part of Enterprise Frontier Safeguards (EFS, in beta), through which Anthropic works with the startup's bucket.

Each role's trust policy demands all of the following:

- The caller is a role in Anthropic's AWS account, `804820989669`, and is in Anthropic's AWS organization.
- Its name starts with `anthropic-storage-broker-`, or with `anthropic-review-broker-` in the case of the `review` role.
- It supplies the startup's external ID.
- It supplies a source identity from the set that this particular role permits.

Six of the seven roles therefore expect the storage prefix, and one expects the review prefix. The setup file from the Claude Console holds each role's full policy.